**Q: I always thought remote dev environments were about stopping source code from walking out the door. Is that still the main reason teams use them?**

That was their main earlier purpose, but Anthropic Deputy CISO Jason Clinton describes a shift. In "How Anthropic secures its AI-native software development lifecycle" (July 21, 2026), he wrote that remote coding was previously used mainly to contain intellectual property, and that more mature AI coding teams were adopting these environments to contain agents.

His enduring principle for the Code stage has two parts. Shifting security left means closing the loop between discovering a vulnerability and updating the instructions that shape how Claude generates code. Teams should also limit the blast radius, which he ties to the Principle of Least Agency, and restrict what an agent can access with hard boundaries as appropriate.